**`clientCapabilities` limits what a server may rely on (SEP-2575)**

`clientCapabilities` is the client's declaration, sent with every request, of the optional features it can handle. SEP-2575, a Final Model Context Protocol (MCP) proposal created 2025-06-18, says a server MUST NOT rely on capabilities absent from that declaration. If processing a request requires an undeclared capability, the server MUST return a JSON-RPC error specifying the missing capabilities. On HTTP, the response status code MUST be `400 Bad Request`. The SEP is preserved as accepted, and the current MCP specification remains authoritative.